"Least likely to change the answers" is the strongest accurate description of a Claude API latency change that has not been verified. It expresses a relative likelihood and stops short of a guarantee, which is why it replaces the words "free" and "safe". The phrase should be paired with the check that would confirm it, normally a run of the project's eval (its quality test set) on the workload in question. A timing cannot serve as that check, because a timing says nothing about quality.